**Briefing: the Bajaj Finance connector for Claude**

The Bajaj Finance connector is listed in the Claude marketplace. A connector links Claude to an outside service, and this one links it to a person's Bajaj Finance account. Its listing summarizes the purpose in one line: "View your Bajaj Finance loan status, upcoming EMIs, and EMI Card limit." EMI stands for equated monthly instalment, the regular payment on a loan.

**What it is for.** Once connected, an account holder can check loans, dues and the EMI Network Card in plain language. According to the listing, this works without logging into the Bajaj Finance app or website.

**How access begins.** The listing says that users sign in securely with their registered mobile number. After that they put ordinary questions to Claude. The two examples that it offers are "When is my next EMI due?" and "How much limit is left on my EMI Card?"

**Where it stops.** The connector is read-only. It retrieves the account holder's information, and there are three things that it never does on the person's behalf:

- make payments;
- change the account;
- submit applications.

A person who asks when the next EMI falls due can therefore learn the answer through Claude, but the connector will not pay that instalment.